When a tracker shows that someone has been stuck for days, such as a teammate waiting 4 days on an approval, the next questions concern how the issue was escalated and where it stands now. Continuing the same conversation in Claude.ai, the user can have Claude find every mention of the problem across Slack, email and meeting notes. This deep dive on a blocker returns the complete escalation history and the current status.